Two allowances in Claude's fallback credit beta exclude each other. The first belongs to tokens from refused requests sent with `server-side-fallback-2026-07-01`: the retry may omit a field, such as `output_config.task_budget`, that the fallback model rejects. The second applies when the refused request contained no `thinking` field and the retry states that thinking is off. Only a retry that makes no such omission can set `thinking` to `{"type": "disabled"}` and still redeem the token.